**Which compliance activity shows that an export file was downloaded?**

When an organization's data export file is accessed or downloaded through a signed URL, the Compliance API logs that retrieval as its own event, separate from the export being started or completed. The activity type to look for is `org_data_export_accessed`. A request filtered to that type lists these accesses for the authenticated tenant, meaning the caller's parent organization, or the organization itself when it has no parent.

```
GET /v1/compliance/activities?activity_types[]=org_data_export_accessed
```